**Q: Our Claude Desktop config has `trustBootstrapLocalExec`, but a teammate insists the key is `trustBootstrapDelivery`. Who's right, and do we have to change ours?**

You are both describing the same key at different points in time. Claude Desktop v1.25927.0 (2026-08-04) added the boolean `trustBootstrapLocalExec`, labeled "Trust bootstrap-delivered local commands". Its JSON form in that release was:

```json
{
  "bootstrap": {
    "trustBootstrapLocalExec": "<boolean>"
  }
}
```

Two days later, v1.26832.0 (2026-08-06) renamed it to `trustBootstrapDelivery`. That release kept accepting the previous name, so the rename did not invalidate a configuration like yours. Your teammate has the newer name.